# Design note: what to save when Claude's code pauses

An application that uses programmatic tool calling on the Claude API needs a small record of state for each paused turn. In this feature, Claude writes code that runs in a code execution container and calls the application's tools from there. It requires the code execution tool at version `code_execution_20260120` or later and a supported model such as `claude-opus-5-6`. When the code reaches a tool call, the API pauses and returns a `tool_use` block, and the application resumes the code with a new Messages request.

**The conversation so far.** The new request carries the whole history. Store the original user message and the paused assistant message with all of its blocks: `text`, `server_tool_use` and `tool_use`, with the `caller` field kept on `tool_use`. The application appends one more user message that holds the `tool_result`.

**The container ID.** Take it from the `container` field of the paused response. It is mandatory here, because the API rejects a request that has pending programmatic calls and no container ID.

**The tools array.** Keep the array from the first request and send it again. The paused code can resume only if the code execution tool is still listed, and whatever definitions go out on this request are the ones Claude and the running code have for the rest of the turn.

With those values saved, the Python SDK call is short:

```python
import anthropic

client = anthropic.Anthropic()

response = client.messages.create(
    model="claude-opus-5-6",
    max_tokens=4096,
    container="container_xyz789",
    messages=[
        original_user_message,
        assistant_message,
        {
            "role": "user",
            "content": [
                {
                    "type": "tool_result",
                    "tool_use_id": "toolu_def456",
                    "content": '[{"customer_id": "C1", "revenue": 45000}]',
                }
            ],
        },
    ],
    tools=original_tools,  # code_execution plus query_database
)
```

The record is short-lived. A pending call times out after about 4 minutes, counted from when the code made it, and raises a `TimeoutError` inside the code.